Dispatchers at a commercial refrigeration service see a line from Claude under each routed ticket saying why it went to a given team. Some find the notes helpful and others call them vague. The developer needs something firmer than hallway opinions.

The explainability score turns those opinions into a metric. It evaluates the quality and relevance of the explanations that Claude gives for its ticket routing decisions.

Scoring is done by people. Human raters, who could be the dispatchers themselves, read explanations and grade each one on a scale, for example from 1 to 5. The goal is an average score of 4 or higher. The developer might pull a batch of recent tickets about failing freezers and maintenance bookings, collect the grades, and compare the average with that target.